# Design note: a shell script for Create External Key on Google Cloud (Anthropic managed)

**Goal.** Our provisioning script creates external key configs, the organization-scoped records of KMS keys that workspaces attach to, through the Claude API's beta Create External Key endpoint. It targets Google Cloud (Anthropic managed) first, and we want to know which parts would survive a later move to Claude Platform on AWS.

**The call.**

```bash
curl https://claude.googleapis.com/v1/projects/$ANTHROPIC_GOOGLE_CLOUD_PROJECT/locations/global/claudeOrganization/invoke/v1/organizations/external_keys \
    -H 'Content-Type: application/json' \
    -H 'anthropic-version: 2026-10-21' \
    -H "Authorization: Bearer $(gcloud auth application-default print-access-token)" \
    -d '{"provider_config": {"kms_arn": "arn:aws:kms:us-east-1:111122223333:key/abcd1234-5678-90ab-cdef-000011112222", "type": "aws"}, "user_profile_id": "uprof_01SDCCSbTxrXDpWc1phhtcfK"}'
```

**Portable parts.** Anthropic's examples for Google Cloud (Anthropic managed) and for Claude Platform on AWS both set `Content-Type: application/json` and `anthropic-version: 2026-10-21`, so these two headers go in a shared block. The JSON body is also the same in both examples and can be built by one function.

**Platform-specific parts.** The URL and the credential stay in a Google-only block. The project ID is the single variable in the URL, since the location is `global`. The script holds no Anthropic API key, because `gcloud auth application-default print-access-token` supplies the bearer token. It sends no `anthropic-workspace-id` header, which among Anthropic's three examples appears only in the Claude Platform on AWS one.

**Input check.** The script asks for confirmation of `user_profile_id`, the ID of the user profile that represents one of our customers, because binding a key to a profile cannot be changed later.